**Receivables and payables in BillingMart's MCP server: a comparison**

BillingMart's MCP server, which gives Claude tools for a BillingMart workspace, covers both directions of a business's billing. Accounts receivable (AR) is what clients owe the business, and accounts payable (AP) is what the business owes its vendors. The plugin's listing counts access to both, along with financial reports, among its key features. Sorting the listed tools by name shows how the two sides compare.

| | Receivable side | Payable side |
|---|---|---|
| Creating documents | `create_draft_invoice`, `create_deposit_invoice`, `convert_estimate_to_invoice` | `create_bill` |
| Adding to documents | `add_line_item`, `add_to_invoice` | `attach_bill_document` |
| Client or vendor records | `create_client`, `add_client_contact`, `archive_client` | `archive_vendor` |
| Reports and statements | `ar_ageing_report`, `client_statement`, `collections_insights` | `ap_ageing_report` |

An ageing report groups unpaid amounts by how long they have been outstanding, and the server names one such report for each side. Two further reporting tools, `cash_forecast` and `accounting_export`, have names that are not tied to either column.

Several of the key features in the listing belong to the receivable side: creating draft invoices and estimates, finding clients, and reviewing invoice statuses and payment records. The listing also names the management of recurring billing and the tracking of time, expenses and mileage as key features.